**Where was Gradial planning to use Claude more?**

Anthropic's customer case study on Gradial names three areas in particular: campaign execution, cross-channel content optimization, and Generative Engine Optimization. Gradial is an AI-native platform whose agents carry out the operational work between a marketing brief and a live campaign for enterprise teams. At the time of the case study, which covers its use of Claude Opus 4.7, the company was expanding Claude's role across its execution stack, with those three areas singled out. The third, Generative Engine Optimization, means structuring web content so that it serves both human visitors and the AI models that reference it.